Before his lab bought a Team plan, Mateo spent a year paying for his own individual plan and ran his protein stability analyses in the standalone Claude Science app under that account. All of it sits on his laptop, and he wants those old projects next to his new lab work without copying chats over by hand.

He should open claude.ai/move-claude-science on that same laptop, since members add Claude Science app work to Claude from the computer where they used the app. There he picks which projects to bring. Work done in another organization or account, like his earlier individual plan, can be included as long as it is stored on that computer. One exception applies: some organizations' work can't be added to a different organization. On Team and Enterprise, an admin may also need to allow adding work first.